Priya has just taken over identity administration at a logistics company, and she wants to know what she can do through code about which workspaces are tied to each of the organization's sign-in rules. The Claude API's beta organization endpoints give her three operations on the workspaces of a workload identity federation (WIF) rule. Add Federation Rule Workspace attaches a workspace, List Federation Rule Workspaces shows the ones attached, and Remove Federation Rule Workspace detaches one:

```
POST   /v1/organizations/federation_rules/{federation_rule_id}/workspaces
GET    /v1/organizations/federation_rules/{federation_rule_id}/workspaces
DELETE /v1/organizations/federation_rules/{federation_rule_id}/workspaces/{workspace_id}
```

Every path carries the rule's ID, and only the removal path also names a workspace ID. All three calls need an OAuth access token with the `org:admin` scope, and none of them accepts an Admin API key.